**Why did my computer use loop quit early after I added bash?**

*I copied the example Python agent loop, added the bash and text editor tools, and now it sometimes exits mid-task.*

The example loop declares `computer_toolset_20260801` alone. Its helper, `process_tool_calls`, answers only computer use member calls, the ones carrying `"toolset_name": "computer"`. The exit check is this:

```python
tool_results = process_tool_calls(response)
if not tool_results:
    return messages
```

A turn holding only a `bash` call yields no answered calls, so the loop regards the task as done. Dispatch the `tool_use` blocks for `bash` and `str_replace_based_edit_tool` in the same pass as the computer actions, and include their results with the others. The loop then continues after those turns.